A math teacher who is not confirmed as using IM (Illustrative Mathematics) should see that name nowhere in what Claude produces, and the same goes for OpenSciEd and an unconfirmed science teacher. The rule applies when the subject reference file Claude loaded identifies such a source curriculum. No chat message may mention it, and neither may a header, footnote, rationale section or facilitation note in the documents. Learning Commons Knowledge Graph data can still shape the lesson's design, uncited. This restriction belongs to the copyright guardrail in Anthropic's `k12-lesson-plan-creation` skill.